**What style is the oncall-handoff report supposed to be written in? I'm new to the claude-tag-oncall plugin and can't tell which rules come first.**

The base layer is the section of the `oncall-handoff` skill titled "How to write it — simple, for a reader with no context". The skill's handoff report template, in Anthropic's claude-tag-plugins repository, applies it to every section of the report. It asks for plain short sentences, users before metrics, metrics glossed so a newcomer understands them, and acronyms expanded. Diagrams and charts go out as their own messages, each with a caption. The template then adds its own list of writing rules, which it describes as format checks on top of that section. A team's own process can override the template where it defines a different one.